# Hypothetical postmortem: the long conversation an Inference hooks server never saw

This invented incident shows how a proxy default can defeat an Inference hooks policy. Inference hooks, a feature for Claude Enterprise organizations only, send each governed request to the organization's AI security server, which answers with an allow or deny verdict.

**Summary.** A user attached several long documents late in a lengthy conversation. The prompt frame, the request Anthropic sends before inference starts, came to 3 MB. The server logged nothing, and the prompt went to the model.

**Cause.** The server sat behind nginx with `client_max_body_size` at its 1 MB default, so nginx refused the body. Anthropic counts a rejected body as a webhook failure. The organization had chosen **Allow the request** as its failure handling, so the prompt proceeded without inspection.

**Why the frame was large.** Anthropic does not truncate transcripts. A frame carries the conversation up to the current model call: prior turns, message text, tool calls with their results, and text extracted from attachments. The size did not come from raw file bytes, which only a file frame can hold. System prompts, tool definitions and Claude's hidden reasoning are never part of it either.

**Actions.**

1. Raise the body limit at every layer to the protocol maximum of 64 MiB. The model's context window keeps bodies under about 10 MB in practice, but that figure is not the ceiling. Express `express.json()` has an even lower default, 100 kB.
2. Widen the scanner. Review showed that it read only `attachment` blocks, while document text can also arrive in a `text` block or a `tool_result` block.
3. Record one visibility limit. When Claude is given only a file's path, the transcript shows just the text that tools return from that file.